**Q: Is there a UI for hooks in the Claude Code VS Code extension? Can it edit a plugin's hooks?**

There is a UI, but it can't edit a plugin's hooks. Type `/` in the prompt box to open the command menu and select **Hooks**, which requires version 2.1.269 or later of the Claude Code VS Code extension.

The entry shows the session's hooks by event. From there you can add, edit or remove hooks saved in your user, project and local settings files. Hooks from other sources, such as managed settings (settings set for an organization) or plugins, can't be edited through this entry.